A QA tester has restarted his workshop stack several times, and the bot still won't register with the event server.

For cases where even `--restart` fails, the `/cwc-fix` command of Agent Battle, the Claude Managed Agents workshop in anthropics/cwc-workshops, offers a "nuclear option": a fresh clone in a new directory. The command says this resolved at least one otherwise undiagnosable relay-registration failure, with a clean socket open, an instant 1006, and a server that never sees the message. The old stack is stopped first:

```bash
./setup.sh --stop
cd ~ && git clone https://github.com/anthropics/cwc-workshops cwc-fresh
cd cwc-fresh/agent-battle
```

He then re-exports his three environment variables and runs `./setup.sh` in the new directory. The README's setup step exports three: `ANTHROPIC_API_KEY`, `PARTICIPANT` and `MINECRAFT_EULA`.